An IT developer at a publishing house on Claude Enterprise already has a key that powers an adoption report. Now he wants the same script to fetch token costs and also send invitations to new editors, and he wonders how far that one key stretches.

His Analytics API key is an Enterprise Admin API key, created in claude.ai, that carries the `read:analytics` scope. The scopes on such a key determine what it can call. This one works with two APIs: the Claude Enterprise Analytics API, for engagement and adoption data, and the Usage and Cost Analytics API, for token usage and cost. The cost report therefore needs no new credential.

Invitations are different. Admin API endpoints, such as those for members and invites, require an Enterprise Admin API key with other scopes. The `read:analytics` scope alone does not cover the onboarding part of his script.